**Q: Beyond the feature list, what should I tell `/architecture` about my system?**

Include your non-functional requirements, meaning the needs that go beyond the features themselves. The `/architecture` skill in the Engineering plugin, from Anthropic's anthropics/knowledge-work-plugins repository, names four: latency, cost, team expertise and maintenance burden. According to the skill, these "matter as much as features." So when you ask it to create an Architecture Decision Record or evaluate a design, describe how fast the system must respond, what it may cost, what your team already knows, and how much upkeep you can take on, alongside what the system has to do.